**My understanding is that Valuation Reviewer doesn't trust the files a GP sends in, and only one component ever reads them. Do I have that correct?**

Yes. In Anthropic's anthropics/financial-services repository, the Valuation Reviewer managed-agent template treats GP-provided valuation packages as untrusted and splits the work using three-tier isolation. The tiers are `package-reader`, `valuation-runner` / Orchestrator, and `publisher`. Of those three, `package-reader` is the only one that touches untrusted documents. The `valuation-runner` / Orchestrator tier and the `publisher` tier are both marked as not touching them, and each tier has its own set of tools and connectors.